Priya maintains a .NET service that drafts replies for a customer support team, and it calls Claude through the Anthropic C# SDK, the library developed in the anthropics/anthropic-sdk-csharp repository. Her team wants to move to version 13 this sprint, so she opens the repository expecting a checklist of code changes. The migration note she finds there has one sentence and no upgrade steps.

Nothing is missing from her copy. For version 13 of the C# SDK, Anthropic keeps the upgrade instructions in the migration guide in the Claude API docs, and the repository's note only directs developers to it. Priya should go to the Claude API docs, open that migration guide, and follow it to upgrade her service to version 13.